Logs from a network-configuration agent show something odd. A cheaper Claude model runs the work and can ask a frontier model for help, but since the developer turned its effort down, those requests for help have almost vanished and the pass rate has dropped.

This design is the advisor pattern: a cheaper executor runs the loop and consults a frontier model on hard decisions. It pays off only when two conditions hold. The capability gap between the two models must be wide, and the executor must actually consult.

The consult rate is the fragile variable. Lowering effort can drop a pairing from consulting on most tasks to almost none, and the pairing then scores below the executor alone. The developer should revert the effort change if it gave back accuracy, and read the consult rate beside pass rate and cost per task whenever effort is adjusted.